A furniture showroom has hired two salespeople and lost one. The systems administrator must update who belongs to the team that answers one another's calls in Zoom Phone, without rebuilding the team.

Membership of a call pickup group has three operations of its own in the Zoom Phone API, beneath the group's path:

```
GET    /phone/group_call_pickup/{groupId}/members                 listGCPMembers
POST   /phone/group_call_pickup/{groupId}/members                 addGCPMembers
DELETE /phone/group_call_pickup/{groupId}/members/{extensionId}   removeGCPMembers
```

GCP in the operation IDs stands for group call pickup. The administrator checks the current members with GET and adds the new hires with POST, both on the `/members` path. Removal differs, because the DELETE path ends with an `extensionId`, so she needs the departed salesperson's extension ID as well as the `groupId`. The partner-built Zoom plugin in anthropics/knowledge-work-plugins lists these operations in its Phone reference under the Group Call Pickup tag.